League's adoption of Claude reached 98%, according to Anthropic's Claude Enterprise case study on the company. League builds consumer health experiences for health plans and providers in North America. The starting point for the comparison was about 80%, the adoption level when League's company-wide rollout of Claude began in March 2026.